**Q: Our Claude Enterprise MCP tunnel has a Docker Compose install that's shut down, plus an added host. Can I leave those out of the CA fingerprint check? And should the forward proxy's CA show up?**

Include the stopped install. The comparison against **Certificates** on the tunnel's page needs the certificate authority (CA) fingerprint of every install of the tunnel, running or stopped, including installs that share a host or cluster. On Docker Compose, print each one from that install's own deployment directory. On Helm, use each install's own name and cluster context.

An added host uses the CA of its first host, so expect the same CA for both. Your forward proxy's CA isn't expected among the fingerprints. An Owner performs the comparison on the tunnel's page.